Home brewers use a small C# desktop program to scale recipes, and its author wants Claude to pass a batch size and a grain weight into her scaling method. She has been waiting for the parameter list to be picked up from the method itself.

With the tool runner (beta) in the Claude API's C# SDK, which runs tools when Claude calls them, the JSON schema describing a tool's arguments is spelled out by hand. It goes in an `InputSchema`, set on the `BetaTool` that forms the tool's `Definition`:

```csharp
InputSchema = new InputSchema
{
    Properties = new Dictionary<string, JsonElement>
    {
        ["litres"] = JsonSerializer.SerializeToElement(new { type = "number" }),
        ["grain_kg"] = JsonSerializer.SerializeToElement(new { type = "number" }),
    },
    Required = ["litres", "grain_kg"],
},
```

`Properties` is a `Dictionary<string, JsonElement>` keyed by argument name, with each value produced by serializing a small anonymous object. `Required` lists the names of the mandatory arguments.